A timestamp that is later than a settings change does not prove that the change was picked up. Say a setting is edited at 08:58 and a Security posture response from the Compliance API is stamped 09:00: the controls were all evaluated at 09:00, when the call was made, yet an edit only a few minutes old might be missing from them. The stamp in question is `evaluated_at`, and it records the moment of evaluation only.